**Q: At what point do I escalate to Anthropic? 100% of our message reads in the Safety Cases API are 404s.**

Do two things on your side first. Compare your requests with the limits on message reads (requests to read a flagged message), then try again later. On Claude Platform, also make sure you're sending an access token for flagged messages, since a Developer API key produces this 404.

If every read still fails, contact your Anthropic account team and raise two possible causes:

- Message reads haven't been turned on for your organization by Anthropic.
- Your organization no longer has Anthropic's approval to turn off Anthropic Human Review.